**One plugin for everyday engineering work**

Developers who want Claude Cowork's help with standup updates, code reviews, architecture decisions, incident response, or technical documentation can get all of these from a single plugin. Connecting existing tools is supported but not required, because the package also works on its own. In Claude Cowork, this plugin is called Engineering.